An `EBUSY` error from `mv` or `rmdir` inside a Linux sandbox, or an `rm -rf` of a nested repository that leaves directories and protected files behind, points to parent directories that were turned into mountpoints. This happens to each existing ancestor of a write-denied path, a read-denied file or directory, or a masked credential file, as far up as the allowed write root that covers it. Because these mounts never appear on a lookup path, reading, writing, creating, renaming and hard-linking within or across them is unaffected. Anthropic Sandbox Runtime (srt) calls such directories "pinned".